**Zoom plugin for Claude: which skill handles auth, and which handles API calls?**

Authentication and scope questions go to `zoom-oauth`, and API operations go to `zoom-rest-api`. These two routes come from the routing reference for `zoom-general`, the triage skill of the partner-built Zoom plugin in the anthropics/knowledge-work-plugins GitHub repository. The reference lists them this way:

```
Auth/scopes -> zoom-oauth
API operations -> zoom-rest-api
```

When a single request involves both, the order is set as well. The reference runs skills in the sequence `zoom-general` -> auth -> core product -> events/media, so the auth stage follows triage directly and comes ahead of the core product work.